**"Claude in Slack is not available for your organization"**

This message appears in three places when restricted compliance settings, such as Zero Data Retention (ZDR), block Claude Tag: a direct message (DM) with Claude, the Claude app's **Home** tab, and Slack's assistant panel. Its persistence differs by location. In a DM and in the assistant panel, it is shown only to you and isn't kept in the conversation. The **Home** tab continues to show it.